**Why the completion setting lives outside the workspace**

An agent's file tools could rewrite a file placed in the working directory, including the one that configures the shell behind the `bash` tool. For a local worker of a self-hosted Claude Managed Agents server, that file therefore goes in `$HOME/.config/cma`. Its lines, `$include /etc/inputrc` and `set disable-completion on`, let tab characters survive in commands.

```bash
histchars= HISTFILE=/dev/null INPUTRC="$HOME/.config/cma/worker.inputrc" \
  ant beta:worker poll --workdir "$HOME/cma-workspace"
```

An empty `histchars` ends history references through `!`, `HISTFILE=/dev/null` rules out a history file, and `INPUTRC` points to the config.